Stored credentials that stop working after an upgrade from self-hosted Claude Managed Agents 0.14.0 or earlier are expected if the old deployment ran without an encryption key. Running `cma-server reseal` once the upgrade is done makes them usable. The key itself has to be in place first, as releases after 0.14.0 won't start the server without one. It is one of the database settings, named `CMA_STORE__CREDENTIALS_ENCRYPTION_KEY`.